Killing pods one at a time is how an engineer at a coffee roasting subscription usually makes them pick up changed credentials. An automated tool manages the credential for Claude's link to the roast planner, and that credential has just leaked.

A Claude Enterprise MCP tunnel on Helm has a value for this restart: `tunnel.tokenVersion`. When a secrets tool writes the connect token (the cluster's credential for connecting), the existing Secret stays. First, have the tool write the new token, and confirm that the Secret holds it. Then change `tunnel.tokenVersion` in `values.yaml` to any new value and apply the change, which restarts the pods. The wait ends when no old pod is left and each new pod is Ready, which on Helm means connected. The leaked token must never be written back to the Secret.